**`stream.Err()` came back nil after I read my Claude batch in Go, yet some inputs have no output. Shouldn't it have reported the failures?**

`stream.Err()` covers only a failure of the `ResultsStreaming` stream itself. A single request that failed in the Message Batches API arrives as an item in the stream, typed `anthropic.MessageBatchErroredResult`, with its API error at `r.Error.Error`. Go SDK code has to look in both places:

```go
stream := client.Messages.Batches.ResultsStreaming(ctx, batch.ID, anthropic.MessageBatchResultsParams{})
defer stream.Close()
for stream.Next() {
    result := stream.Current()
    switch r := result.Result.AsAny().(type) {
    case anthropic.MessageBatchErroredResult:
        fmt.Printf("[%s] %s: %s\n", result.CustomID, r.Error.Error.Type, r.Error.Error.Message)
    }
}
if err := stream.Err(); err != nil {
    log.Fatal(err)
}
```

The `.Type` and `.Message` fields tell you why that request failed. Missing outputs can also be canceled or expired results, which have their own types.